`fallbacks` holds three entries at most, each resolving to a different model, in server-side fallback, the Claude API beta that retries refused requests. Each broken rule has its own 400 `invalid_request_error`. For a list that is too long:

```text
fallbacks: List should have at most 3 items after validation, not {count}
```

For two entries that resolve to the same model:

```text
`fallbacks[{index}].model` '{entry}' duplicates an earlier entry in the fallback chain.
```